**`You've hit your session limit` and related messages**

`You've hit your session limit` is one of four messages Claude Code shows when the rolling usage allowance included in a subscription plan runs out:

```text
You've hit your session limit · resets 3:45pm
You've hit your weekly limit · resets Mon 12:00am
You've hit your Opus limit · resets 3:45pm
You've hit your Sonnet limit · resets 3:45pm
```

Each message names the limit that was reached and ends with a reset time. Claude Code blocks further requests until that time arrives.